An approval policy can start model runs, and those runs are paid for with usage credits, so a qualifying Claude organization with credits comes first on the checklist. Next is the Claude GitHub App, both installed on the repository and linked to the organization. Finally, someone needs permission to merge into the default branch, where the policy file lives. These are among the requirements for setting up Claude Approvals, the check that shows who must still approve a GitHub pull request.